**Which Claude Tag reply modes might not be available**

An administrator who scripts Slack channel settings through the Claude Tag API (beta, Claude Enterprise only) can't assume that every way of participating is on offer everywhere. Keeping Claude from ceasing to read a quiet or busy channel depends on that channel, because the mode for it, `always_awake`, might be unavailable there. Opening a thread session for new top-level messages depends on the organization as well: the `thread` mode might be unavailable to all of it. Both are `type` values of the `reply_mode` setting.